Stripping the system prompt and tool definitions out of a summary request may look tidy, but the Claude API expects them to stay as they are on the conversation's other turns. A conversation that never had either simply sends neither. The summary is written under whatever model, system prompt, tools and thinking settings the request specifies. That request is the trigger for on-demand compaction, the beta feature invoked with `"compaction": {"type": "summarize"}` and the `compact-2026-09-04` header.